For a classroom worksheet generator in Ruby, a developer wants Claude to produce a list of three to five famous numbers, every entry with the same shape. Her first attempt put the length limits inside the brackets next to the element type, which is the wrong spot.

In the Anthropic Ruby SDK, a structured output model is an `Anthropic::BaseModel` class that defines the JSON schema for Claude's response. `Anthropic::ArrayOf[T]` declares a typed array whose elements are of type `T`. The array-level constraints `min_items:` and `max_items:` are keywords on the `required` or `optional` call, and they don't go on `ArrayOf`:

```ruby
class FamousNumber < Anthropic::BaseModel
  required :value, Float
end

class Output < Anthropic::BaseModel
  required :numbers, Anthropic::ArrayOf[FamousNumber], min_items: 3, max_items: 5
end
```

The brackets hold only `FamousNumber`, which sets what each element is. The limits of 3 and 5 follow the closing bracket as arguments of `required`.